# Decision Guide: Getting Better Prompts for Claude

A developer who wants stronger prompts for Claude can either study prompt engineering, the craft of writing effective instructions for a model, or use a tool that helps produce a prompt. The options below are those named in evaluation answers of the Claude Cookbook guide "Retrieval augmented generation" (July 2, 2024), so they describe what was recommended at that date.

## Background on the model being prompted

A pretrained large language model (LLM) is first trained on unlabeled text. That stage alone does not make it good at following instructions or answering questions. Claude differs from such a base model because it went through additional training and fine-tuning, including RLHF (reinforcement learning from human feedback), which makes it more capable at various tasks.

## Choosing a resource

| Your situation | Resource | What it offered |
|---|---|---|
| You learn best from many examples | GitHub prompting tutorial | An example-filled tutorial |
| You want something lighter | Google Sheets prompting tutorial | A lighter-weight version |
| You need a prompt for one particular task | Prompt Generator | Help creating high-quality prompts tailored to specific tasks |

The two tutorials were the recommended ways to learn prompt engineering with Claude. They differ in weight: pick GitHub for the example-filled treatment and Google Sheets for the lighter one.

The Prompt Generator serves a different purpose. Anthropic introduced it on May 10, 2024 as a tool for creating prompts, so it suits someone whose immediate goal is a tailored prompt for a defined job.